Code that already holds an SDK client can get a worker for a self-hosted Managed Agents (beta) environment from that client instead of importing the class. What comes back is an `EnvironmentWorker`, no different in class from a directly imported one. The factory is `client.beta.environments.work.worker(...)`, found alongside `environments.work.poller`, `environments.work.stats` and `environments.work.stop`.

```python
worker = client.beta.environments.work.worker(...)
```